One example of a self-hosted Managed Agents (beta) worker imports a class, and another asks the SDK client for a worker. The difference is only in how the worker is obtained, because both yield one class. The client route is the factory `client.beta.environments.work.worker(...)`, found next to the `poller`, `stats` and `stop` methods. What it returns, and what the direct import names, is `EnvironmentWorker`.